**Worked example: two developers try fast mode with Claude Fable 5.2 on Google Cloud**

Consider two engineers on the same team, both using Claude Code with Claude Fable 5.2 through Google Cloud in the EU region. They have read Anthropic's changelog entry of November 10, 2026, which was filed under the API account type and which announced Google Cloud support for fast mode, an alternative to Claude Code's standard speed.

The first engineer looks at her installed version and finds that it predates 2.1.322. Anthropic gave Claude Code 2.1.322 as the minimum release for fast mode on Google Cloud, with any later release also qualifying, so her next move is to update. Once on a qualifying version, she types the command that the changelog's screenshot showed enabling fast mode in a terminal running Fable 5.2 via Google Vertex AI:

```
/fast
```

The second engineer is already on 2.1.322 and enters the same command. Suppose Google Cloud refuses fast mode in his case. According to Anthropic, Claude Code responds to such a refusal by falling back to standard speed, so his session runs at the standard rate.

The two cases call for different responses. The first engineer was missing a requirement that she could fix herself by updating Claude Code. The second engineer met the version requirement, and the standard speed he ended up with is the fallback behavior Anthropic described for a refusal from Google Cloud.